**Does `end_block_index: 2` mean the third block was cited too?**

*My Claude API `search_result` block has three text blocks: authentication, rate limits, error handling. A citation came back with start 1 and end 2. I read that as covering blocks 1 and 2, but the text only mentions rate limits. Bug?*

That output is correct. `start_block_index` counts from 0 and `end_block_index` is exclusive, so the pair 1 and 2 selects one item of the `content` array: the second text block.

```json
{
  "type": "search_result_location",
  "cited_text": "Rate Limits: The API allows 1000 requests per hour per key.",
  "source": "https://docs.company.com/api-guide",
  "title": "API Documentation",
  "search_result_index": 0,
  "start_block_index": 1,
  "end_block_index": 2
}
```

The error handling block sits at index 2, outside the range, which is why `cited_text` is only the rate limits sentence.